**Q: Found a third-party MCP for our system. What gets checked before it's used?**

Seven things, under Tier 2 of the access ladder in the Claude for Manufacturing plugin's custom-connector skill. A community or third-party MCP server is faster than building a connector, but it will see the customer's production data, so it gets a real security review. The evaluation answers each of these and writes *not found* where the listing is silent:

1. Publisher, maintainer and when it last changed
2. Licence, and what it depends on
3. Transport: local `stdio` or remote
4. Where it runs and who hosts it
5. Read-only access, enforced at the credential
6. Scope requested, and where it sends data
7. Who owns the security review